**Timeline: Claude at Montgomery County Food Bank, from adoption to next steps**

This sequence follows Anthropic's customer case study on Montgomery County Food Bank in Texas.

**Adoption.** Jay Martin, Marketing and Communications Manager, saw capability climbing quickly when Claude Opus 4 arrived and told President and CEO Scott Burns. The food bank then signed up for a nonprofit license.

**Results reported at the time of the case study.** Reduced operating costs allowed the food bank to deliver more food while keeping overhead near 4%. Savings reached partner agencies too: after a Claude in Excel comparison of one agency's purchases against the food bank's at-cost prices, that agency became the first to buy through the food bank and cut its spending by 40% while serving the same neighbors. Martin's advice to other teams was: "If you want your team of five to feel like a team of 15, use Claude. It allows more focused and precise work."

**Plans for the coming months.** The team intended to extend this work. The food bank was adding a GPS routing system that year. Burns planned to use Claude Fable on the strategic plan, which he aimed to finish by year end, and he wanted an estimated return for every fundraising and program effort so that he could send resources where they reach the most neighbors.

**Expected longer-term effect.** Burns predicted that the biggest impact would be the ability to do new and impactful things he could not have done otherwise. "I'm going to be a much better steward of dollars as a result of this capability," he said.